The Clerq MCP, a plugin in the Claude marketplace, connects large language models (LLMs) to Clerq's semantic patent search engine and to its retrieval capabilities. That search engine is proprietary to Clerq. The plugin's listing claims that making this connection "will dramatically improve patent research workflows," and it credits the improvement to the access that the LLMs gain.